**What Claude can do versus how Claude should do it**

Two questions arise when Claude works with a service like Notion, Asana or Linear. What Claude can do depends on a connection offering real-time data access and tool invocation, and Anthropic's skills guide assigns that connectivity role to MCP. How Claude should do it depends on knowing effective use of the service, including its workflows and best practices, and the guide assigns that knowledge role to skills.